**A 409 on the second run of a setup script**

Hana automates account setup for a research lab. Her script registered the lab's identity provider with Anthropic on Monday, and when she reran it on Tuesday the same request came back with HTTP 409.

The cause is the `name` parameter of the Claude API's Create Federation Issuer endpoint, `POST /v1/organizations/federation_issuers`, which adds a trusted OIDC issuer for workload identity federation. A name must be unique within the organization, and a duplicate returns 409. Monday's run had already taken the name.

The administrator chooses the name, within a fixed format: a slug of lowercase letters, digits and hyphens, between 1 and 255 characters long. `lab-cluster-2` fits, while `Lab Cluster 2` does not because of its capitals and spaces. If Hana needs a second issuer, she gives it a name that is not yet used in the organization.